Why would claude.ai or Slack reject a Claude Tag edit from the person who owns the organization? The likely cause is Claude Tag read-only mode, which blocks certain manual changes while it's on and makes no exception for owners on those changes. The mode is part of working with the Claude Tag API, which is limited to Claude Enterprise organizations and is in beta under the header `experimental-claude-tag-2026-10-21`.